For a classroom demo, Rafael wants Claude Code to have exactly two tool connections and none of the others the sample repository brings along. He has been renaming the repository's `.mcp.json` before class and renaming it back afterward.

Two command-line flags do this more cleanly. The connections are MCP servers, which give Claude Code access to external tools. When Rafael starts the session with `--strict-mcp-config`, Claude Code loads the servers he passes with `--mcp-config` and skips those configured in places such as `.mcp.json`. The repository stays untouched.

The version matters. Claude Code normally asks for approval in interactive sessions before using project-scoped servers from `.mcp.json`. Skipping that prompt for the project-scoped servers it isn't loading under `--strict-mcp-config` requires Claude Code v2.1.246 or later, so Rafael should confirm his version before the demo.